`tests.json` is a file that the agent maintains in the root of the generated app in Anthropic's archived riv2025-long-horizon-coding-agent-demo. It tracks which tests pass and which fail. The security layer protects it: bash commands cannot modify it, only the Edit tool can, and only after the agent has read evidence. That evidence is a screenshot file, or a `-result.txt` file for backend tests, opened with the Read tool. The function `_validate_test_result_modification()` in `src/security.py` enforces the rule before any test is marked as passing.